A developer who needs to alter how the Anthropic Python SDK makes HTTP connections to the Claude API, for instance to add a proxy, usually wants to retain the timeouts and connection limits the SDK ships with. To preserve those defaults, avoid handing the SDK a plain `httpx2.Client`, and rule out entirely any client built with the `httpx` package. The right value for `http_client` is one of the SDK's own classes: `DefaultAsyncHttpxClient` in async code, or `DefaultHttpxClient` in sync code, as in `Anthropic(http_client=DefaultHttpxClient(proxy="http://my.test.proxy.example.com"))`.